`access_control.allow_cidrs` is a gateway setting that triggers a start-up message while it is empty. Claude Code 2.1.329 changed that message from a start-up warning into a notice that is shown at every start and boxed in text logs. The notice says never to expose the gateway to the public internet.